**Q: The cloud providers guide uses the Foundry User role. I plan to assign that to the Entra app for Claude Security as well. Is that fine?**

No. The Claude Security plugin's CI.md says not to use Foundry User, because that role can also read the resource's API keys. For the GitHub Action on Microsoft Foundry, create a custom role with `az role definition create`. It has empty `Actions`, a single `DataActions` entry, and the resource group as its assignable scope. Assign it to the job's Microsoft Entra application on the Foundry resource alone.

```json
{
  "Name": "Claude Security plugin scan",
  "Actions": [],
  "DataActions": ["Microsoft.CognitiveServices/accounts/AIServices/providers/action"],
  "AssignableScopes": ["/subscriptions/SUBSCRIPTION_ID/resourceGroups/RESOURCE_GROUP"]
}
```